**Carrying information from one conversation to another**

An application built on the Claude API may need Claude to save something during one conversation and look it up in a later one. The information can live in files under the developer's control, with the developer's application executing every call and returning a `tool_result`. Anthropic supplies the schema for this and has trained Claude on it. The feature is the memory tool, one of the Anthropic-schema client tools.